Offering whole objects as the choices for a field produces a 400 error in Claude structured outputs, as in this fragment:

```json
{ "enum": [{ "size": "small" }, { "size": "large" }] }
```

Simple values work, and the output reproduces one of them exactly:

```json
{ "type": "string", "enum": ["small", "large"] }
```

That exact match comes from `enum`, or from `const` for a single value. Both are limited to nulls, booleans, numbers, and strings. JSON outputs and strict tool use share the restriction, while Claude 5.5 and earlier models differ in some rules.